`bootstrapEnabled` goes back to `true` once your bootstrap server, the HTTPS endpoint that returns each Claude Desktop user's configuration, is available again after an outage workaround that set the key to `false`. Also remove the inference keys from the device profile, and have users restart Claude Desktop. Then revoke the temporary credential, if you created one for the profile.